Two habits keep files from Claude's sandbox where they belong on a local disk. When an application downloads a file from the Claude API's code execution tool, it should write into a directory reserved for that output, and it must never use the supplied filename unsanitized, since directory parts in the name allow path traversal. The sanitizing call is `path.basename()` in TypeScript or `os.path.basename()` in Python.

```typescript
import fs from "fs";
import path from "path";

const outputDir = "generated";

function saveDownload(filename: string, data: Buffer) {
  fs.mkdirSync(outputDir, { recursive: true });
  fs.writeFileSync(path.join(outputDir, path.basename(filename)), data);
}
```